A retired teacher holds a fund and has heard that the company running it uses AI. He wants to understand why a firm that pays people to choose investments would bring in a machine at all.

T. Rowe Price's reason follows from the kind of firm it is. It is an active manager, which means its investment decisions rest on its own fundamental research. Its analysts and portfolio managers read and evaluate large volumes of information, then apply their judgment to reach a view. According to the September 10, 2026 announcement with Anthropic, the firm's goal in using Claude is to give those analysts and portfolio managers more capacity for this type of work. One example is asking Claude Cowork to synthesize complex information, which leaves investment professionals more time for analysis and debate.